Run the same code of a Claude-powered app through its eval more than once and note the cases that switch between pass and fail. Then look at how far the score moved from the previous round to the current one. If the switching is as large as that movement, the edits cannot be credited with it. `/claude-api hillclimb` labels such failures variance, meaning the loop has hit the noise floor on that lever, and offers raising reps or changing target after reporting the best variant so far.